A small architecture firm hosts its Claude Enterprise MCP tunnel with Docker Compose so that Claude can reach a project database. While replacing the certificate authority (CA) that setup created, its IT contractor has removed the old CA files and holds a setup token from an Owner. He needs to generate the new CA.

From the deployment directory on the first host, he runs the setup component and pastes the token when prompted. The token is passed in as `API_TOKEN`:

```bash
(
  printf 'Setup token: '; read -rs API_TOKEN; echo
  export API_TOKEN
  docker compose run --rm -T -e API_TOKEN setup </dev/null
)
```

Setup writes its CA and the proxy's server certificate into `data/`. It keeps any CA it finds there, which is why the old files had to go first. A good run ends its log with `init completed successfully`.